Upload requirements in the Claude Enterprise Plugins API are shared between two operations: creating a plugin and adding a version to an existing one. A version sent to `POST /v1/organizations/plugins/{plugin_id}/versions` gets no looser rules than a brand-new plugin. An upload that breaks the requirements is rejected with `400`. Size has its own status code: a request body over 200 MB is rejected with `413`.